**I keep seeing the name Elicit come up alongside Claude. Is it something I can actually add to Claude, or is it a separate website?**

You can add it to Claude. Elicit is a plugin listed on the Claude marketplace at claude.com/marketplace/plugins/elicit, and its listing page has an "Add to Claude" link. The one-line description on that listing is "Search and analyze scientific papers," which sums up its job: finding academic literature and working through what the papers contain. If you want Claude to look up scientific papers and analyze them, the Elicit marketplace page is where you go to add the plugin.